`ANTHROPIC_AWS_WORKSPACE_ID`, `AWS_REGION` and `ANTHROPIC_AWS_API_KEY` are three environment variables that configure an SDK client for Claude Platform on AWS. The first carries the workspace ID and the second carries that workspace's AWS region. Replace the example values with your own:

```bash
export ANTHROPIC_AWS_WORKSPACE_ID='wrkspc_01AbCdEf23GhIj'
export AWS_REGION='us-west-2'
```

The third, `ANTHROPIC_AWS_API_KEY`, holds the key and applies when you authenticate with an API key instead of SigV4 request signing.